# 中央社新聞 CNA TAIWAN NEWS: A News Archive Connected to Claude

中央社新聞 CNA TAIWAN NEWS is a connector in the Claude marketplace, listed at claude.com/marketplace/plugins/cna-mcp. A connector of this kind gives Claude a set of tools for reaching outside data, and here the data belongs to Taiwan's CNA, known in Chinese as 中央社. With the connector added, Claude can query CNA's proprietary database directly, and the listing says that the resulting answers can be traced back to the original news articles. The English tagline states the same idea in five words: "Taiwan CNA news, sourced answers."

The listing describes the scale of the material with three figures. It counts more than four million news releases, over forty thousand world yearbook entries and more than three million news photos. Each figure is given as a lower bound, so the collections are described as larger than these round numbers.

CNA's own content is not the only input. According to the listing, the connector also draws on publicly available information from third parties, and it names government bulletins and fact-checking reports as examples. An answer produced through the connector can therefore rest on two kinds of material: what CNA holds in its database and what other organizations have made public.

Access carries one stated condition. The English text of the listing reads "Requires an active account," and the Chinese text says that a subscription plan must be registered before use: 使用前需註冊訂閱方案.